**Managed settings and the Claude Code release channel**

Managed settings give enterprise deployments of Claude Code a way to enforce one release channel for the whole organization. The release channel determines which versions auto-updates and `claude update` install. It is controlled by `autoUpdatesChannel`, whose values are `"latest"` (the default) and `"stable"` (typically about one week old). Homebrew, apt, dnf and apk installations take their channel from the cask name or repository instead of that setting.